**`/plugin install <git address>` in Claude Code**

The `/plugin install` command in the Claude Code terminal gained a new kind of argument in version 2.1.337, released December 4, 2026: a git address. A user could type or paste an address in any of three forms, one beginning with `git@`, one beginning with `https://`, or the short `owner/repo` form. Claude Code then installed the plugin from that address, and the plugin was usable right away.

```text
/plugin install owner/repo
```